**Q: Upgrade's finished (0.17.0 to 0.20.0, Kubernetes). Can I turn `dispatcher.retentionDays` back up today? One of our agents is still paused, if that matters.**

It does matter, so wait. In a Kubernetes deployment of self-hosted Claude Managed Agents that you upgraded from 0.17.0 or earlier, a paused agent is a reason to hold `dispatcher.retentionDays` at `0`. Keep it there until that agent's sessions have run again. Finishing the upgrade doesn't meet that condition.

The value was set to `0` before the upgrade because 0.17.0 and earlier can delete files that a session still needs whenever it is higher than `0`. If you have several paused agents, the same rule covers each one's sessions.